On-demand compaction reuses four settings from the request that asks for it: the model, the system prompt, the tools and the thinking settings. The summarization call of this Claude API beta (header `compact-2026-09-04`) runs with those values. Two of them, the system prompt and the tools, should match what the rest of the conversation uses. On a model with preserved thinking, a mismatch invalidates the thinking in any turns that the application keeps.